**Q: When an AI gives me an exact figure, an author's name and a URL, I figure it must know what it's talking about. Detail means accuracy, doesn't it?**

No, precision is a reason to check more carefully. Fabrication by generative AI concentrates in specifics: names, dates, statistics, citations, URLs and quotes. Claude Academy's AI Capabilities and Limitations course gives the rule that the more precise a claim is, the more it warrants verification. The cause is Next Token Prediction, the mechanism by which the model writes word by word from what tends to follow what, which runs into trouble when "true" has to be separated from "sounds true." Confirm the figure, the author and the link independently before relying on them.